**Why a resumed turn needs a budget**

One long answer from Claude can turn into many charges, because every request that the Claude API serves for the turn is billed, including a retry. Repeating a failed resuming request may also cause server tools to execute another time. The recommended guard against open-ended cost is a budget for the whole turn, set by the application that uses Resumable Messages, the beta feature that continues paused responses with a resumption token.